Writing a comment of several lines in Claude Docs calls for Shift+Enter on Windows or Shift+Return on Mac, which starts a new line in the comment box. Bringing a person into the comment is done by typing @. Once the text is ready, Enter or Ctrl+Enter posts it on Windows, and Return or Cmd+Return does so on Mac. Abandoning the draft, or leaving the box, is the job of Escape.